The `rfq-to-quote` skill in Claude for Manufacturing tells Claude to run every member step through its member skill: load that skill's SKILL.md before the step and produce what it produces. The members are `customer-inquiry-intake`, `data-consolidate` and `quote-build`. The skill's stated reason is that a chain that prices from memory of its members drops exactly the rules that make the price defensible, namely the hours ladder, the default variance threshold and the outbound check.